# How to fork a Claude Code conversation into the background and find the copy

These steps use agent view, the research-preview screen (`claude agents`) that lists background sessions as rows. They assume agent view is turned on.

**1. Run `/fork` in an interactive session.** v2.1.212 gave the command its current job of copying the conversation into a new background session while the original keeps running. The forked-subagent behavior that `/fork` had before moved to `/subtask` in that release. With agent view turned off, `/fork` kept the forked-subagent behavior.

**2. Read the confirmation.** v2.1.216 reduced it from several lines to one, showing the copy's state, the name of its agent view row and its session ID. The line ended with `runs in the origin tree` only when the copy runs in the main working tree, or with `edits this checkout` only when it edits the checkout you have open. It stopped restating the permission mode that the copy inherits.

**3. Open the copy.** Pass the session ID to `claude attach`, or click the name. Clicking, added in v2.1.216, backgrounds the session you are in and opens agent view in the copy's session.

**4. Read the rows.** A row's name may come straight from prompt text. In v2.1.211 Claude Code began discarding a session-naming reply that answers or refuses the prompt instead of labeling it, as can happen with a prompt that is mostly a link.

**5. Follow a pull request badge.** v2.1.217 rendered the badge on a row as a hyperlink even where terminal hyperlink support can't be detected, such as over SSH or tmux. Earlier versions showed plain text there. To get plain text, set `FORCE_HYPERLINK=0`.